**I've done initiation reports, where a spreadsheet model is a must. Am I right that an earnings update from Anthropic's earnings-analysis skill can go out without one?**

Yes. The earnings-analysis skill in the anthropics/financial-services repository treats the DOCX report as the primary deliverable of an earnings update and marks a full XLS file as optional, in contrast to initiation reports, where it is required. Step 14 handles the case where a full financial model already exists for the company from initiation. In that case the skill has Claude update the model with the quarter's actual results, revised estimates for future quarters, and an updated valuation.